Offering a tool to the model starting partway through a conversation is possible in the Claude beta Messages API. The request declares the tool, or an MCP (Model Context Protocol) toolset, in `tools`, and a directive that references it makes it available from the directive's position forward. Without the `inline-tools-2026-09-15` beta, the reference has to point at something in `tools`. That directive is the `tool_addition` block, and the reference goes in its `tool` field.

```json
{
  "type": "tool_addition",
  "tool": {"type": "tool_reference", "name": "lookup_order"}
}
```